**Asking Claude to stay on a design review**

Suppose a design review should be checked each weekday, the reviewer nudged after two weekdays of silence, and the thread told once approval arrives, with comments alone not counting as finished. One Slack message to Claude Tag covers all of those conditions:

```text
@Claude every weekday, check the design review discussed in this thread. If it's gone two weekdays with no reviewer reply, nudge them here; when an approval lands, post that it's done. Done means approved, not just commented on.
```